# Lookup table: seven causes of a refusal that survives `fallbacks`

Use this table when a request with server-side fallback (beta `server-side-fallback-2026-07-01`, on the Claude API or Claude Models on Google Cloud, Anthropic managed) still ends in a refusal. Server-side fallback retries a request that a safety classifier refused on another model. Open `stop_details` and `usage.iterations` first, then work down the rows, which run from most to least likely.

| Rank | What you see | What happened | Next step |
|---|---|---|---|
| 1 | A `fallback_message` entry | A fallback model ran and also declined | Rephrase the request |
| 2 | `recommended_model` names a model | That model was rate limited or overloaded | Call it directly, or raise its rate limits |
| 3 | An excluded refusal category | Some categories are never retried | Handle the category outside server-side fallback |
| 4 | `fallbacks` was `"default"` | The category might have no recommended model you can access | Try naming models in `fallbacks` |
| 5 | The request used a message thread | The API might skip a fallback model | Send the full conversation with no thread |
| 6 | The request has a schema | Some structured outputs and strict tool use cases get no fallback | Check whether yours is one of those cases |
| 7 | A tool call was streaming | A refusal while a tool-use block is open isn't retried | Retry yourself and redeem the fallback credit |

Row 4 has a condition. Naming models is possible only when the requested model has permitted fallback models, which `GET /v1/models/{model}` reports in `allowed_fallback_models`. A named list also cannot rescue row 3, since an excluded category is never retried by server-side fallback.